"Test setup" is the Claude Console button that checks a customer-held Amazon S3 bucket after the Enterprise Frontier Safeguards (EFS) Terraform setup file has been applied. It and later checks read the bucket's configuration. Two kinds of lifecycle change cause a failure, either at "Test setup" or at one of those later checks: a required rule is missing, or an expiry rule has been added. Leave the rules exactly as the file writes them. The `review_expiry_days` variable is the supported way to choose how long review files last.